"Write some test questions for yourself and answer them using the knowledge base, just to make sure you understand how to use the knowledge base properly." This line ends the user prompt in Anthropic's IT support example for Claude, and it works as a self-test. The knowledge base held two entries, and Claude produced two simulated user questions. The first concerned a forgotten email password and was answered from the Active Directory password entry. The second asked how to reach internal resources from home and was answered from the VPN entry.